**Adding bucket number two: can I just extend the template that made the first?**

*My habit is to keep related resources together in one CloudFormation stack. This is for EFS storage in AWS.*

Set that habit aside here. Enterprise Frontier Safeguards (EFS, in beta) lets you connect more than one customer-owned bucket in the same AWS account, so a second bucket is allowed. The condition is that each bucket has its own CloudFormation stack. If you provision with Terraform, the equivalent rule is one Terraform folder per bucket.

Leave the first bucket's stack or folder as it is, and create a separate one for the new bucket. If the new bucket is for a different Anthropic organization, it needs its own KMS key as well.